**`provider_config` when registering an EFS key (Python SDK)**

`provider_config` tells `client.organization.external_keys.create` which key is being registered. For Enterprise Frontier Safeguards (EFS, beta) on Google Cloud, its `type` is `"gcp"` and its `key_name` is the Cloud KMS key's path through project, location, key ring and key. The call requires admin access rather than a Console Admin API key. Save the ID in the response, which starts with `ekey_`.

```python
client = anthropic.Anthropic()

external_key = client.organization.external_keys.create(
    display_name="efs-google-cloud-us",
    provider_config={
        "type": "gcp",
        "key_name": "projects/KEY_PROJECT_ID/locations/LOCATION/keyRings/KEY_RING/cryptoKeys/KEY",
    },
)

print(external_key.id)
```